Phase 1 of QuickDesign's MCP server ships read-mostly tools. The stated aim is to get the OAuth and transport plumbing battle-tested before paid generation is added. The MCP tool table in the quickdesign skill lists 10 tools, covering Spy Brands (QuickDesign's competitor ad library), models, costs, saved designs and brand scraping, and every one of them is shown at a cost of 0.